**Don't clear a connection just to make an error go away**

Removing the existing link can look like the quick fix when a user profile turns out to be tied to some other Claude organization, but doing so stops billing that profile's customer. The customer may have no wish to move, and the approver might just be using an account without the ability to approve for the linked organization. Asking about their intent comes first. This applies to `user_profile_already_linked` in the Claude Platform OAuth linked billing beta, when the description starts `This user profile already has an active connection`.